**Q: Is my resumption token spent if I send it to token counting?**

I'm holding a token from a paused Claude turn and want to measure the request size first. I'm nervous that the counting endpoint will either reject the field or use up the token. Also, does the half-finished block count?

**A:** You can count safely. The token counting endpoint accepts the `resumption` parameter from Resumable Messages (beta, header `resumption-2026-10-08`):

```json
"resumption": { "type": "enabled", "token": "Er0BCkYIBxgC..." }
```

The number you get back does include the incomplete block, the one the turn paused inside. Afterward the resumption token remains usable, so the same value can go into your real resuming request. The SDK's automatic resuming doesn't apply to token counting.